An old backup archive from a book publisher's deployment server was shared through a public link. The developer who maintains the manuscript-tracking assistant knows that it held a connect token for the Claude Enterprise MCP tunnel, and thinks it may have held a setup token and key files too. Is revoking and replacing the connect token enough?

The leaked-token steps are narrower than this incident. They cover one kind of exposed token, either setup or connect, and their last step, deploying new connect tokens, applies only when a connect token leaked.

When both kinds of token or anything else could be exposed, such as stored keys, a host, or an Owner's account, the team first checks the guidance on when to respond to a compromise. Only the research preview check (a **Beta** badge, a **Beta token**, or no **Connect tokens** section) comes ahead of that.